**Turning designs into production-ready code**

Teams that want to generate and edit UI components starting from a design can find a visual development platform for this in Powered by Claude, the claude.com list of businesses that use Claude. It leverages Anthropic for the component work and connects to Figma, to any Git provider and to the team's own backend, using native integrations and the Model Context Protocol (MCP). The platform, whose stated function is converting design into production-ready code with AI, is Builder.io.